Standard connect token replacement for a Claude Enterprise MCP tunnel, which means switching each install to a new token before the old one is revoked, has two exceptions. A leaked token is handled through the leaked-credential response instead, and that holds for research preview tunnels too. An existing research preview tunnel in claude.ai requires reading the guidance on upgrading from research preview first. Its page shows a **Beta** badge or **Beta token**, or lacks a **Connect tokens** section.